Moving a running workload from a staging workspace to a production workspace is not just a matter of reusing the token it holds. Under Workload Identity Federation on Claude Platform, the exchange at `POST /v1/oauth/token` fixes the workspace of each token that it mints, so the staging token stays tied to staging. The workload needs a second exchange, made after the production workspace's `wrkspc_...` ID has been placed in `ANTHROPIC_WORKSPACE_ID`, the variable from which the Anthropic SDK reads the workspace scope.